`CLAUDE_CODE_OVERLOADED_RETRY_MAX_DELAY_MS` is an environment variable introduced in Claude Code 2.1.296. It sets a longer maximum delay for the backoff used when Claude Code retries an overloaded (529) request. `allow_large`, from the same release, is an option on the Read tool. With it, Claude can read a text file past the usual size limits in one call, when it needs the whole file and the context has room.